**Estimating migration effort for a sprint ticket**

*My lead wants a list of what the Claude Fable 5.2 move touches, and the real change comes next sprint. Any shortcut?*

The `/claude-api` command covers both stages. For this sprint's estimate, ask Claude for a read-only report of what would break:

```text
/claude-api list what breaks moving to claude-fable-5-2. Don't edit code.
```

The last sentence of that prompt tells Claude to leave your files alone. When the work is scheduled, have Claude migrate the existing project:

```text
/claude-api migrate this project to claude-fable-5-2
```

In both commands, `claude-fable-5-2` is the model ID for Claude Fable 5.2.